A machine learning lead at a fintech startup is unsure how to decide whether a newly released model should replace the one in production. Hebbia, which builds research and diligence software for finance professionals, offers one approach. Its applied AI research team, led by Adithya Ramanathan, puts every new model through a finance-specific benchmark, head to head against the model it would replace. The benchmark is hard on purpose, and the team expands what it measures with each release so that it keeps pace as models improve. Founding product manager Divya Mehta explained the stakes in July 2026: "The bar is extremely high, and our customers hold us to that extremely high bar—and rightfully so." Those customers make investment decisions at very large scale based on work built in Hebbia.